Not every marketplace in a Claude Enterprise organization can receive a newly uploaded plugin. Only `manual` marketplaces that the organization owns qualify. One that syncs from Git or has reached 1,000 plugins answers `400`, and the way forward is a different `manual` marketplace or an edit to the repository. A member's personal marketplace is refused with `403`. An ID from outside the organization gives `404`, so look IDs up with the list marketplaces endpoint. The destination is set by `marketplace_id` on the Plugins API's `POST /v1/organizations/plugins`; skip it and the plugin enters the library marketplace, which first use creates.